**Q: I just installed Anthropic's Claude for Financial Advisors plugin. Where does the little demo of CAIS's assistant come from, and when should I expect to see it?**

The demo is governed by the file `providers/cais/new-advisor-example.md` in the Claude for Financial Advisors plugin. That file sets the rules for showing a new advisor an example of what CAISey, CAIS's assistant, can answer. Those rules apply during onboarding, and only once CAIS is connected. You should not expect the example at other times: a read of CAIS never shows it. So if Claude is simply pulling information from CAIS, the sample question and answer do not appear.